**Q: Our alerts are structured JSON. If I put that JSON into `text` when firing a Claude Code routine, the endpoint will parse it into fields, won't it?**

It won't. On the experimental routine fire endpoint (`POST /v1/claude_code/routines/{routine_id}/fire`), `text` is freeform and is never parsed. If you place JSON or any other structured payload in it, the routine, which is a saved prompt, repository and connector setup in Claude Code on the web, receives it as a literal string next to its saved prompt.

Moving the alert's keys to the top level of the request body doesn't help, because unknown body fields are ignored. You can still send the JSON as a string inside `text`, as long as it stays within 65,536 characters.